**Omitting `time_bucket_width`**

`time_bucket_width` is optional on the Claude API's beta Get Cost By Dimension endpoint. When a request leaves it out, there are no time buckets: every row aggregates the requested range. Both `starting_at` and `ending_at` are rounded down to the hour, so the request below covers 09:00 to 17:00 UTC. Organizations with HIPAA readiness enabled cannot use the endpoint.

```http
GET /v1/organizations/analytics/cost?starting_at=2026-09-01T09:20:00Z&ending_at=2026-09-01T17:45:00Z&group_by[]=model
anthropic-beta: analytics-usage-cost-2026-08-24
```